**Q: I found a skill called tres-rollup-review in the TRES Finance plugin. What is it for, and will it create rules in my ledger?**

It won't create anything. The tres-rollup-review skill, part of the TRES Finance plugin for Claude Code, takes a fully specified rollup rule and computes exactly which sub-transactions that rule will claim, with every one of its filters applied. It then flags genuine problems before the rule is created: zero matches, overlap and config mistakes.

Its job ends at measuring impact and flagging issues. The skill never executes mutations, and it does not design or propose new rollups. Designing rollups belongs to a separate skill in the same plugin, tres-rollup-rules.